**The document-critique template in the playground plugin**

The document-critique template is one of the templates in the playground plugin of Anthropic's claude-plugins-official GitHub repository, stored at `plugins/playground/skills/playground/templates/document-critique.md`. A playground is a self-contained HTML file with interactive controls, a live preview and a prompt to copy out. This template covers playgrounds that help review and critique documents: SKILL.md files, READMEs, specs, proposals, or any text that needs structured feedback with an approve/reject/comment workflow.